**Code review: a completion check that trusts one field too much**

This Python helper comes from a platform's offboarding job for Enterprise Frontier Safeguards (EFS) on Claude Platform. The job removes the eligibility mark from a customer's user profile, retrieves the profile once, and passes in the value of `programs.efs`.

```python
def efs_ended(efs_value):
    if efs_value is not None:
        raise RuntimeError("Mark removal failed")
    return True
```

**Comment 1: a step is missing upstream.** Ending EFS starts with moving the customer's traffic off EFS. The mark comes off second, by turning off **EFS eligible** on the user profile in the Claude Console or through the API, with the same request used for zero data retention (ZDR). The job should skip removal for any customer who will be served with ZDR. Deleting a user profile also removes the mark, but this job keeps the profile.

**Comment 2: one immediate read is too early.** The comparison with `None` is right for Python, where JSON `null` appears that way. The field usually clears within seconds, so retrieve the profile again rather than failing at once. A value that remains after 10 minutes means some features might still be in effect, and the job should alert someone to contact the Anthropic account team.

**Comment 3: the error message can be false.** Anthropic might also have approved the customer's own EFS application. Removing the platform's mark leaves that approval standing, so `programs.efs` can keep its value or regain it later. For such a customer, the traffic move is what ends EFS through the platform.